**Reviewing a PR that finds a Claude Enterprise custom role with `if role.display_name == ...`. It passes today. Should I approve it?**

Ask for a change. `display_name` is the right field for showing a role's name, but it is a weak thing to match on. For a role that Anthropic provisioned, the value can differ from the label shown in claude.ai, and Anthropic might change it. The lasting reference is the role's `id`, so the code should store that and fetch the name when it needs one. With the Python SDK and a `read:members` key:

```python
client = anthropic.Anthropic()

role = client.beta.organization.rbac_roles.retrieve("rbac_role_01CdEfGhIjKlMnOpQrStUv")

print(f"id: {role.id}")
print(f"display_name: {role.display_name}")
```